**Designing a table for thread records**

A perfume retailer's data engineer is storing a row for each agent that works on product copy, and marks every column as required. Inserts begin failing on the usage figures and on the column that links a row to a bulk job.

The rows mirror `SessionThread` objects from Claude Managed Agents (beta), one for each thread, the isolated event stream an agent runs in. A `SessionThread` carries `id`, `status`, `agent`, `parent_thread_id`, `workflow_run_id` and `archived_at`, while `stats` and `usage` are optional, so those two columns have to allow a missing value.

`workflow_run_id` needs to accept null as well. It is set only on threads belonging to a dynamic workflow run, which the agent starts for work with many pieces, and it is null on all other threads. `parent_thread_id` is null too for the primary thread, which is the session-level event stream.